**`requires_action` outranks `budget_reached`**

In Claude Managed Agents (beta), `requires_action` marks a thread that is waiting on an answer from the client, and `budget_reached` marks one paused at the session's spend cap. If a multiagent session has one thread in each state, the session level reports `requires_action`, because a pending ask takes priority over the cap. That request still has to be answered. Your reply is a settle event, meaning an event that settles work already in progress, and the budget does not block it.